**Could the whole office get the same setup?**

In late November 2025, Mei, who manages a small translation office, wanted to try custom instructions for Claude, called Skills, and give them to all her staff at once in Claude.ai.

Anthropic's November 19, 2025 article "How to create Skills: Key steps, limitations, and examples" said that Skills in Claude.ai were then individual to each user. It described org-wide management and sharing capabilities as coming soon. In the meantime, Anthropic suggested a shared document repository with skill specifications, to prepare for the upcoming features and establish good governance practices.

The article gave Claude.ai users these starting steps: enable Skills in Settings → Features, create a first project at claude.ai/projects, and try combining project knowledge with Skills for the next analysis task.